**Claude Tag is in our workspace. Any list of example prompts?**

Yes. Claude Academy offers "Tasks to try with Claude Tag in your workspace," a catalog of tasks to try handing to Claude Tag once it is in your workspace. Every task in the catalog comes with two things: the prompt that starts it and what comes back. You can therefore see the wording of a request and its result before trying it yourself. The catalog is part of the collection "Building effective human-agent teams," alongside "Best practices for using Claude Tag" and "Hand Claude Tag your first task."